**Q: If we adopt Anthropic's oncall-kit, does Claude become the thing that notices outages and decides when to wake someone up? I've run on-call for years and that worries me.**

It doesn't. The kit's `templates/routines.md` file says "Claude is never in the detection path". Your existing deterministic alerting stays the source of truth: PagerDuty or an equivalent tool fires alerts into your alert channels, and page-worthy alerts page humans directly, exactly as before.

Claude's standing role begins after an alert has fired. It watches the alert channels and triages what fires, through the kit's second routine, a standing prompt that a human pastes into the channel. That routine has Claude post a diagnosis in the alert's thread and propose fixes without executing anything.